Which Brevo plan does a user need in order to connect their account to Claude? Any of them will do, going by the Claude marketplace, where the listing states that the connection is offered on every Brevo plan. The entry in question is the Brevo plugin, whose tagline is "Analyze campaigns, know your audience and create drafts".